The curator of a shared cell atlas keeps receiving new studies from collaborators. He wants to bring each one in, but he doesn't want to rebuild the atlas model each time or disturb the layout that colleagues already rely on.

scArches, short for single-cell architecture surgery, addresses this. The scArches reference (`scarches_mapping.md`) in the scvi-tools skill of the bio-research plugin, in Anthropic's knowledge-work-plugins repository, lists four things that it enables:

- mapping new data to existing reference atlases
- extending models with new batches or studies
- transfer learning without full retraining
- preserving the reference structure while integrating the query, which is the incoming dataset

The second and fourth points match his situation most directly: a new study can extend the model while the structure of the reference is kept. The third explains why he doesn't need to retrain the whole model for each arrival.